A freelance consultant, Tomasz, works for five clients on five different databases and keeps forgetting how each one expects a table to be named in a query.

The SQL dialect reference in the data-context-extractor skill, part of the data plugin in Anthropic's knowledge-work-plugins repository, gives the form for each:

```
BigQuery:              `project.dataset.table`
Snowflake:             DATABASE.SCHEMA.TABLE
PostgreSQL/Redshift:   schema.table
Databricks/Spark SQL:  catalog.schema.table  or  schema.table
MySQL:                 `database`.`table`
```

BigQuery wraps the whole three-part name in one pair of backticks, whereas MySQL puts backticks around the database and the table separately. Snowflake uses three parts, shown in uppercase. PostgreSQL and Redshift use two parts, lowercase by convention. In Databricks, the three-part form that begins with a catalog is the Unity Catalog form, and the two-part `schema.table` is the alternative.